**Syntax for `WithOptions` in the Anthropic C# SDK**

*What do I actually pass to `WithOptions`? I want a different base URL and a 42-second timeout for one call.*

Pass a lambda that receives the options and returns the modified version. A C# `with` expression, which produces a copy with chosen properties changed, is a convenient way to build it. Here `client` is an `AnthropicClient` and `parameters` is a `MessageCreateParams`:

```csharp
using System;

var message = await client
    .WithOptions(options =>
        options with
        {
            BaseUrl = "https://example.com",
            Timeout = TimeSpan.FromSeconds(42),
        }
    )
    .Messages.Create(parameters);

Console.WriteLine(message);
```

`BaseUrl` is a string and `Timeout` is given as a `TimeSpan`. Chaining `.Messages.Create` onto the result sends the request with those values, while `client` keeps its own configuration.